**Q: My structured output schema uses `nullable`. Will it work on Claude Sonnet 5.6?**

Replace it before you migrate. When you use structured outputs (responses constrained to your schema) or strict tools (tools marked `strict: true`) with Claude Sonnet 5.6 on the Claude API, most keywords that aren't part of JSON Schema cause a 400 error, so strip them out. To allow a null value, use an `anyOf` with two branches: the schema you already had, and `{"type": "null"}`.

Before:

```json
{ "type": "string", "nullable": true }
```

After:

```json
{ "anyOf": [{ "type": "string" }, { "type": "null" }] }
```

Look through your output schemas and your strict tool schemas for other nonstandard keywords as well.